A rubric or a pairwise judge is the grading that `/claude-api build-eval` prefers when an eval's gold (expected) outputs were produced by a model under comparison. Either one takes the place of reference-match scoring, which in that situation rewards imitating the model that wrote the gold. The workflow tells the owner of the Claude application about the problem. It also offers an alternative: have a human verify a sample of the gold outputs first.